An observability engineer notices a gap in her dashboards: some developers used Claude Code all week, yet no telemetry arrived from their sessions and nobody saw an error. One cause of silent loss like this is a failing `otelHeadersHelper`, the configured helper for OpenTelemetry headers. Claude Code 2.1.275 added a startup warning for that case. When an `otelHeadersHelper` is configured and it fails, the warning appears as Claude Code starts. Its purpose is to get sessions that silently export no telemetry noticed. The engineer can ask her developers to run version 2.1.275 and report the warning if it shows at startup, which points her to the helper as the thing to investigate.